Two features sit on Hana's roadmap as product lead: a quick-reply box with a three-sentence prompt, and a code explorer where engineers question a huge source tree over and over. She has time to speed up only one and wonders which would gain more from preparing the context while people type.

The code explorer is the better candidate. Speculative prompt caching, the Claude Cookbook pattern of sending a 1-token request during typing so that the prompt cache is warm on submit, is most effective with large contexts of more than 1000 tokens that are reused across queries. The Cookbook's own example fits that description: roughly 150k tokens of SQLite b-tree source code that a user wants to ask about. A three-sentence prompt falls outside the conditions where the pattern works best.